# Migration checklist: deprecations in Claude Agent SDK for TypeScript 0.3.340 and 0.3.345

Each item below was announced ahead of a later release that changes or removes the old behavior.

- [ ] **Declare the MCP SDK if you import it.** Version 0.3.340 deprecated the peer dependency `@modelcontextprotocol/sdk`, which is version 1 of the Model Context Protocol SDK. A 0.3.x release, 7 days or more after 0.3.340, replaces it with `@modelcontextprotocol/server` `^2.3.0` (MCP SDK v2). If your code imports from `@modelcontextprotocol/sdk` and your app doesn't declare it, add it to your own dependencies now, because the release with the v2 peer removes it.

- [ ] **Find every use of `createSdkMcpServer().instance`.** The v1 server held there was deprecated in 0.3.340 as well. It becomes a v2 server with a new type when the peer changes. Calls to `createSdkMcpServer({ name, tools })` and `tool()` keep their arguments.

- [ ] **Set `settingsDelivery` explicitly.** Version 0.3.345 deprecated leaving it unset, because a future release defaults to `'initialize'`. That value, new in 0.3.345, sends inline `settings` and `sandbox` once Claude Code has started, not on its command line.

| Your Claude Code version | What to do |
|---|---|
| 2.1.327 or newer | `'initialize'` is available |
| Older than 2.1.327 | Update Claude Code, or set `'argv'` |

- [ ] **Stop streaming old conversation messages.** Since 0.3.345, `assistant` and `compact_boundary` messages passed to a `query()` prompt stream or `streamInput()` trigger a warning, and a later release will refuse them. Switch to `resume` to continue a chat.